Mei has just joined a two-person startup and is asked to set things up so that coding jobs can be handed off from the company chat. Anthropic laid out the steps on December 8, 2025, when it introduced delegating tasks to Claude Code from Slack in beta as a research preview. First, Mei makes sure the Claude app is installed in the Slack workspace, which is done through the Slack App Marketplace. Once it is installed, she authenticates with her Claude account. After that, she can start mentioning @Claude for coding tasks. One requirement sits outside Slack: she needs access to Claude Code on the web, because Claude needs that in order to route coding tasks. Mei confirms that access before posting her first request.